**Any way to give a Claude agent a token allowance for the whole job?**

*My agent runs a loop on the Messages API, and I want one number that covers the full task. If there's a setting, is it a hard cap?*

Look at task budgets. A task budget is a token budget that spans a full agentic loop, and you set it through the Messages API parameter `output_config.task_budget`, that is, the `task_budget` field inside `output_config`.

On your second question, the budget is advisory. Treat it as guidance on how many tokens the loop should use, and don't rely on it as an enforced ceiling. Two properties define the feature: its scope is the entire loop, and its unit is tokens.